The spend report in Claude Enterprise is a CSV file of the organization's spend data, exported from the analytics dashboard. The admin chooses the period it covers, which can reach up to 90 days back. Every row represents one member's use of one model, and it gives the product, the requests, the tokens, and the spend.